**Q: I thought resuming a session in the Python Agent SDK always loads the whole history. Is there really no way to go back to an earlier message?**

There is one, from Python Agent SDK 0.2.137 onward. The `resume_session_at` option of `ClaudeAgentOptions` takes a message UUID. When you resume, the conversation loads only up to and including that message.

Use it with `resume`, which names the session. It usually goes with `fork_session=True` as well, which gives the branch a new session ID instead of continuing the original session.

```python
from claude_agent_sdk import ClaudeAgentOptions

options = ClaudeAgentOptions(
    resume="<session-id>",
    resume_session_at="<message-uuid>",
    fork_session=True,
)
```

The default is `None`.